The pipeline-review skill, part of the Endgame plugin for Claude, reviews active GTM (go-to-market) pipeline. A review can be scoped to reps, managers, teams, segments, regions, accounts or time periods. According to the skill's description, it should be used when a user asks for a pipeline review, a forecast inspection, or a look at deal risk or slip risk.